CircleCI's work with Claude started broadly. The company encouraged teams across engineering, operations and go-to-market to experiment for prototyping, iteration and analysis. JP Leblanc, CircleCI's SVP Engineering, described the effect this way: "By providing a single, robust platform for AI exploration, we saw adoption numbers soar."